**Remembering what a user prefers between sessions**

An agent that is supposed to carry a user's preferences from one session into the next needs persistence beyond the context window. Compaction summarizes a conversation and tool-result clearing drops old tool output, while cross-session persistence in the Claude API comes from the memory tool, so try that first. Users can change their minds, which leaves a saved preference outdated. The policy on personally identifiable information (PII) and other sensitive data is the second thing to watch. The Claude Cookbook presents this choice as something to test against your workload.